Optional on a worker host, `ANTHROPIC_BASE_URL` replaces the default API endpoint that a self-hosted Claude Managed Agents (beta) worker uses. Leave it unset to keep the default. A different variable, `ANTHROPIC_WEBHOOK_SIGNING_KEY`, lives on a webhook handler host, where it verifies incoming webhook payloads. You set both of them yourself.

```bash
export ANTHROPIC_BASE_URL="..."            # worker host, optional
export ANTHROPIC_WEBHOOK_SIGNING_KEY="..." # webhook handler host
```